Four separate complaints reached the developer who runs a pet-adoption site's coding agent. It surveys options it won't pursue, explains root causes at length, writes heavily structured pull request descriptions and leaves comments that narrate the next line. He planned one prompt rule per complaint.

The agent runs on Claude Fable 5, which can elaborate in all four ways when un-steered, especially at higher effort (the setting that trades intelligence, latency and cost). Its instruction following is strong enough that a brief instruction steers most behaviors, with no need to name each one. A short brevity instruction is as effective as listing every pattern. It can include lines such as:

```text
Lead with the outcome.
The way to keep output short is to be selective about what you include (drop details that don't change what the reader would do next).
```

One instruction of this kind can replace his four planned rules.